**Where a long playbook belongs**

A support lead named Tomás wrote a three-page guide to handling refund escalations. He planned to paste the whole thing into his team's Slack channel and tell Claude to remember it, on top of the few short rules the team had already saved.

That plan works against how Claude Tag (Claude in Slack) stores instructions. Each channel has a memory budget, the budget is limited, and long entries crowd out everything else. A three-page guide would compete with the rules his team already depends on.

Tomás should split the material by length. Short instructions go into channel memory, stated explicitly, for example `remember for this channel: always post reports as a table`. The full escalation guide goes into a repository Claude can read. Afterward he can ask Claude what it remembers about the channel to see which short instructions were kept.